A developer on a video-editing app wants to justify moving the team's coding agent to Claude Fable 5.2. He lines up its SWE-bench Pro numbers from Anthropic's Claude Platform measurements next to Claude Fable 5.1 and Claude Opus 5.5 and treats the gaps as exact.

Three conditions belong in his write-up. First, the Claude Fable 5.2 figures are one run each at `low` and `high` effort. Second, they cover 463 problems graded in containers without network access, while the Claude Fable 5.1 and Claude Opus 5.5 figures beside them were graded with network access. Only the problem set is matched, and the grading setup differs. Third, Claude Fable 5.2's costs are estimates, because the cache-read and cache-write metering was applied to each attempt's token totals rather than to each request.

He should test the upgrade on the app's own tasks before switching.